**`inline-tools-2026-09-15`: platforms and full definitions**

`inline-tools-2026-09-15` is a beta header that enables mid-conversation tool changes on four platforms: the Claude API, Claude Platform on AWS, Claude Models on Google Cloud (Anthropic managed) and Microsoft Foundry. Under it, a `tool_addition` block is not limited to a `tool_reference`, which names a tool declared in `tools[]`. Its `tool` can hold a complete definition instead:

```python
{"type": "tool_definition", "definition": {...}}
```

During the beta, the computer use and browser use tools can't be defined this way; declare them in `tools` and add them by reference.